**Two rows, one name**

Hana, a data engineer, keeps a conversation called `my-session` and has sent it off to run unattended more than once. Her list ended up with two rows labeled identically, and she had to open each one to learn which was newer.

That list is Claude Code's agent view, a research-preview screen opened with `claude agents` that shows each background session as a row. Before v2.1.246, backgrounding a named conversation again added another row under the identical name. Claude Code v2.1.246 made it possible for the new row to receive a numbered name, such as `my-session (2)`, while the existing row kept its original name. When Hana sees a numbered name on v2.1.246 or later, that row is the new one, and plain `my-session` is the row she already had. Claude Code can number the name; it is not promised for every case.